A one-hour access token, limited to Claude on Google Cloud plus the user's name and email address, is what a remote host receives during a Code session over SSH unless a launcher on the host starts that session. Claude Desktop keeps the token renewed, and anyone acting as the SSH user or as root on that machine is able to get hold of it. The behavior needs Claude Desktop 20.12914.0 or newer, Claude Models on Google Cloud (Anthropic managed) as the provider, and in-app Google sign-in with **Google OAuth scopes** left empty or kept within the default.